Rosa has time for one course this year and two career directions in mind. She has noticed that people in one field seem to work alongside AI on hard problems, while people in the other hand routine tasks to it completely. She wonders whether that difference should change what she studies.

Claude Academy's career planning guide says it should. Roles heavy on augmentation, where AI acts as a thinking partner, require strong judgment and creative direction. Work focused on automation, where routine tasks are delegated entirely to AI, demands technical fluency in managing AI systems.

To check her impression, Rosa can look up both occupations in the job explorer of the Anthropic Economic Index, which shows AI adoption patterns across hundreds of occupations. She can then ask Claude which skills will matter most for each role as AI changes it.